**Switching models came out on top when we ranked our Claude API cost levers by potential savings. So that's the first thing to ship, right?**

No. The ranking tells you which levers have the largest savings ceilings; it does not set the order of application, and a report should label it that way. Application follows a fixed sequence. The free wins go first, led by prompt caching, and also include input-token hygiene, loop hygiene, output-token hygiene and batch processing. These lower spend without lowering output quality.

Tradeoffs such as budgets, effort, model choice and multi-model architectures come last, because each one changes what the model can do, and overshooting costs quality. Your model switch stays on the shortlist, but it waits until the applicable free wins are in.